Repeating the same inference location on every Claude Messages API call is often unnecessary. A workspace can hold a fallback that takes effect each time a request names no location, and that fallback is `default_inference_geo`. For a single call that should run in a different allowed geography, add `inference_geo` to that `POST /v1/messages` request, on a Claude 4.6 or later model. On Claude Models on Google Cloud (Anthropic managed), the fallback is fixed at `"global"`.